A feature that an application relies on may be missing when it calls Claude through the Anthropic managed offering on Google Cloud, because some features are unsupported there. Once the application's needs have been compared with the documented list, the remaining work is credentials, settings and the right SDK client. For Claude Models on Google Cloud (Anthropic managed), that client is `AnthropicGoogleCloud`.